The Claude Compliance API, which serves these endpoints only to Claude Enterprise organizations, gives its file content endpoint and its artifact content endpoint different response shapes. The file content endpoint streams the stored file as a chunked binary response. The artifact content endpoint answers with a JSON object instead: `content` holds exactly the text of the requested artifact version, while `title` and `artifact_type` describe the artifact. An artifact here is a versioned document, such as code or Markdown, that the assistant generated or updated in a chat.